**Making Claude sound the way you need**

If a draft from Claude reads in the wrong voice, tell it in everyday words how the text should sound, or paste in a sample written in the style you are after. A casual piece might call for "Make this more conversational," and a weightier one for "This should sound authoritative and formal." Such direction is needed because, left without it, Claude falls back on its default tone, which is helpful and professional and does not suit every purpose.